**If nothing gets loaded until a Skill is needed, how does Claude even know my Agent Skill exists?**

One small part is loaded every time. At startup, Claude loads each Agent Skill's Level 1 metadata, the `name` and `description` from the YAML frontmatter, and includes it in the system prompt:

```yaml
---
name: pdf-processing
description: Extract text and tables from PDF files, fill forms, merge documents. Use when working with PDF files or when the user mentions PDFs, forms, or document extraction.
---
```

This costs roughly 100 tokens per Skill. Claude matches requests against the `description` to decide whether to trigger the Skill, so it must state both what the Skill does and when to use it. The `SKILL.md` body and any bundled files load later.